**`--font-sans` and `--color-text-primary` in an MCP App**

`--font-sans` and `--color-text-primary` are two of Claude's host style variables, the CSS custom properties that Claude hands to an MCP App widget through `hostContext.styles.variables`. Once they are on `:root`, they set the typeface and color of the widget's body text:

```css
body {
  font-family: var(--font-sans, system-ui, sans-serif);
  color: var(--color-text-primary, light-dark(#141413, #faf9f5));
}
```

The font falls back to `system-ui, sans-serif`, and the color falls back to `light-dark(#141413, #faf9f5)`, so the text remains readable when the widget is rendered outside a host.